**Two skills, one row, nothing erased**

A customer quality liaison is watching a deadline for notifying a buyer about bad parts. A colleague is about to start the investigation, and she worries that the deadline will vanish from the shared entry. The colleague has the reverse worry: a repeat of the write-up might wipe his findings.

The claude-for-manufacturing plugin's quality register record contract rules out both. The `root-cause-capa` skill, which drafts the 8D investigation, never blanks the escape clock, the `escape_clock` field holding the NCR's notification deadline. The `ncr-writeup` skill, when re-run on an NCR (nonconformance report), never blanks the 8D fields.

The rule exists because an update replaces the whole row. Each skill reads the existing row first and carries forward every field it does not own.